A molecular biologist's export mixes numbers that the machine read directly with numbers that were worked out afterward. She asks how to tell which ones count as original readings in the converted file.

The Field Classification Guide, part of the instrument-data-to-allotrope skill in Anthropic's bio-research plugin, calls direct instrument readings the "ground truth" data. Its rule for the Allotrope Simple Model (ASM) is that a direct reading not computed from other values in this analysis goes in `measurement-document`. The fields include `absorbance` (0.523 AU), `fluorescence` (12500 RFU), `total-cell-count` (2.5e6 cells), `peak-area` (1234.5 mAU·min), `retention-time` (5.67 min), `cycle-threshold-result` for a Ct value (24.5) and `mass-concentration` for a measured concentration (1.5 mg/mL).

Her Ct values therefore go in `cycle-threshold-result`. A concentration derived from a standard curve fails the test, because it was computed, and the guide places it in `calculated-data-aggregate-document`.